A new hire at a software agency is updating the team's onboarding notes, which name several security skills to use with Claude. She wants to check which names are still current before she tells colleagues to rely on them.

Three skills in the Arcjet plugin, which is listed in the Claude marketplace, are deprecated, meaning they are no longer the recommended choice: `add-ai-protection`, `add-guard-protection` and `add-request-protection`. They still appear among the plugin's contents, but each description begins with the same notice: "Deprecated: use the `arcjet` skill instead." She replaces all three names in the notes with `arcjet`. The listing describes that skill as adding Arcjet security protection to HTTP routes, AI agent tool calls, MCP servers, background jobs and queue workers.